Pydantic models are what the Anthropic Python SDK returns as responses, and they come with helper methods for conversion. On a message returned by `client.messages.create(...)`, `message.to_json()` produces a JSON string and `message.to_dict()` produces a Python dictionary.

```python
from anthropic import Anthropic

client = Anthropic()

message = client.messages.create(
    max_tokens=1024,
    messages=[{"role": "user", "content": "Hello, Claude"}],
    model="claude-opus-5-6",
)

json_str = message.to_json()  # JSON string
data = message.to_dict()  # dictionary
```

Both helpers are called on the same response object, so no second request is involved.